A garden-center chain is about to launch an agent that researches plant care. During testing it quoted a hobby forum, and the horticulture lead wants it to draw only on a handful of university extension sites. The developer's stopgap is a sentence in the prompt asking it to prefer those sites.

Claude Managed Agents (beta header `managed-agents-2026-04-01`) offers a configuration-level control for this. The web tools, `web_search` and `web_fetch` in the `agent_toolset_20260401` toolset, accept allowed-domain and blocked-domain lists in their configuration. A production deployment can use these lists to fence an agent to the sites it should trust.

Here the developer would put the extension sites on the allowed list, or put the forum on the blocked list. The exact config shape for these lists is described in the Managed Agents documentation under "Configuring the toolset".